Priyanka is building a small internal dashboard in Go. One screen needs an overview of the records at `/v1/dreams` on the Claude API, and a second screen opens a single record when a teammate clicks its row.

Two beta methods in the Anthropic Go SDK (anthropic-sdk-go) match these screens. For the overview, `client.Beta.Dreams.List` sends GET /v1/dreams and returns `*pagination.PageCursor[anthropic.BetaDream]`, a cursor page of dream objects. For the detail screen, `client.Beta.Dreams.Get` takes the dream ID as a string, sends GET /v1/dreams/{dream_id} and returns one `*anthropic.BetaDream`. Both methods also take a params struct and return an error.

```go
// client is an existing SDK client
page, err := client.Beta.Dreams.List(ctx, anthropic.BetaDreamListParams{})
dream, err := client.Beta.Dreams.Get(ctx, dreamID, anthropic.BetaDreamGetParams{})
```